# Design note: how many spare processes to keep

**Context.** Our editor application uses `prewarm()` from the TypeScript Agent SDK, an alpha function available in v0.3.282 or later. A spare is a Claude Code process started before its session is known; `claim()` assigns it to a session. The application offers three session profiles, and each has its own plugins and MCP servers.

**One spare per profile.** Options such as `mcpServers`, `hooks`, `canUseTool`, `settingSources`, and `plugins` are fixed by the `prewarm()` call, and `claim()` cannot alter them. Because our three profiles differ in these values, a single shared spare won't work, and we keep a separate one for each set of values.

**Memory budget.** An unclaimed spare uses roughly 230 to 260 MB while it waits. Three of them idle at about 690 to 780 MB in total, and every profile we add raises that figure by one more spare.

**Waiting location.** By default a spare sits in a private temporary directory under the Claude Code config directory. Setting `options.cwd` in `prewarm()` makes it wait there instead. The default suits local use. If we later use `spawnClaudeCodeProcess` to run Claude Code on another machine or in a container, we must supply an `options.cwd` that exists in that environment, since the default directory is created on the local machine.

**Work that remains at claim time.** Prewarming doesn't cover everything. These steps wait for `claim()`:

- moving to the working directory passed to `claim()`
- running SessionStart hooks
- starting stdio MCP servers
- loading CLAUDE.md and git context

A profile with SessionStart hooks or stdio MCP servers still does that work after the user opens a folder.